**Q: Hi all, total newcomer. My Claude Managed Agents agent said it started a workflow run, and now I feel blind. What should my app be listening to?**

Listen to the session's event stream, which is where workflow runs (beta) are reported. A workflow run is one execution of a multi-agent program that the agent wrote. As it starts, you receive `workflow_run.created`, which carries the run's name, its description, and its phases.

A phase is a named stage of the run, for instance "Read the contracts." A workflow can split its work into such stages, and the phase events on the same stream tell you how the run is advancing through them.